`scripts/render.py` is an example of a script path that can be read relative to a skill's `SKILL.md` file, and authors of custom skills should keep their script paths readable in that form. The reason is how one surface handles skills: it takes the entire skill folder, with the scripts inside it, and places a copy in the code execution sandbox. That surface is chat on claude.ai.

```text
render-chart/
├── SKILL.md
└── scripts/
    └── render.py
```